A help desk technician at a bank gets a ticket: an employee's Claude Code turns down every prompt and command with the same message. The bank requires a particular plugin on its machines, and that plugin has stopped running.

This is intended behaviour of `sec-default`, the mod built into Claude Code (a mod is a plugin whose behaviour lives in a hooks module). The built-in copy's first four hooks, `state.set`, `turn.step`, `tool.run` and `!ui.resolve`, read as absent until the engine has a use for them. While the engine reports that a mod the organization requires has stopped running, they refuse new work with one message.

The refusal lasts until that mod runs again or is no longer required, so the technician's fix is one of those two outcomes. On a person's own machine the built-in copy hears no such report.